`target`, `direction` and `hold` are the keys of the `goal` object in `_state.json`, the state file for an eval hill-climb on a Claude-powered app. Together they record what the loop optimizes. This entry asks for lower cost while accuracy is held:

```json
"goal": {"target": "cost_usd", "direction": "lower", "hold": ["accuracy"]}
```

Here `target` names the field being moved, `direction` says which way, and `hold` lists what has to stay steady. If the goal goes unrecorded, a resumed session can silently revert to climbing the score.